What a teacher's plan says about a math worksheet has to match what is actually printed on it. For that reason one row is filled in only after the worksheets are final: Claude lists, in order, the numbered problems with their printed scaffolds, any tier-only add-ons, the exit ticket, the "If you finish early" anchor task and the Reflect prompt. "On request" supports and dropped organizers stay out, each tier gets its own cell, and items are named rather than restated, since restating is the usual cause of overrun. This is the Worksheet tasks row in the `k12-lesson-differentiation` skill's math reference, from anthropics/k12-teacher-skills.